**The relaxed setting behaves like the strict one**

Oleg, a Windows administrator, wanted the Claude desktop app to check only the MCP denylist in local Code tab sessions. He put `"desktopMcpServersListScope": "off"` in a managed settings file on machines that also receive an MDM policy. Users then found the allowlist applied in Chat and Cowork, which is how `"all"` behaves.

The value `"off"` has placement rules. It belongs in server-managed settings or in an MDM or OS-level policy. A managed settings file is suitable only on a device with no MDM or OS-level policy and no Claude Code value in the HKCU registry. When it is set elsewhere, or when `managedSourcesBehavior` is `"merge"` in any managed source, Claude Desktop can read `"off"` as `"all"`.

Oleg moves the key into the MDM policy and confirms that no managed source uses `"merge"`. The setting requires Claude Desktop v6.28899.2 or later.